**Artifact templates in Claude**

Templates are the starting points that users pick when they create an artifact in Claude, such as Slides, Docs, Design or Data. On Team and Enterprise plans, an admin decides which ones are available by opening Organization settings > Artifacts and turning on the wanted templates under Templates. Turning a template off has no effect on artifacts that users already made with it.